**Emailing the results page failed on size**

*Chatty one, sorry. I built an extra HTML page beside `report.html` for my Claude API eval hillclimb (rounds of changes, each scored on an eval set). After five rounds it's too big to attach. I embedded tool results so nobody has to hunt for them. Wrong call?*

Yes. Embedded evidence repeats for every case, every rep (a repeated attempt at a case) and every round, so its volume is cases x reps x rounds. With 40 cases, 3 reps and 5 rounds, that makes 600 copies. Replace tool results, transcripts and large artifacts with links. Readers can still check the numbers, because each score cell should point to its trace file whenever that file exists.